**Q: Minimal Python to call the commerce-agents shopping agent through the Claude Agent SDK?**

Use `make_options` and `run_turn` from the `shopping_agent_sdk` package together with the SDK's `ClaudeSDKClient`:

```python
from claude_agent_sdk import ClaudeSDKClient
from shopping_agent_sdk import make_options, run_turn

options, toolset = make_options(backend=MyStorefrontBackend())
async with ClaudeSDKClient(options=options) as client:
    result = await run_turn(client, "I need a tent for two people", toolset=toolset)
```

`MyStorefrontBackend` stands for your own `StorefrontBackend`; leave out `backend` and the mock store is used. The result carries three fields. `result.text` is the reply, `result.ui` is a list of `{"component": ..., "payload": ...}` items for your app to render, and `result.tool_calls` lists the tool names in the order they were called.